**If Claude in Microsoft Foundry only invoices after the fact, how do I keep an eye on where the month's spend is heading?**

Use Azure's Cost Management, which can both monitor and forecast the costs associated with your Claude usage.

Two different clocks are involved. Metering happens every hour: usage is recorded in Claude Consumption Units (CCUs), the unit that Foundry bills Claude in. Invoicing happens once a month in arrears, meaning after the usage has occurred, and the charges appear on your Azure bill through the Azure Marketplace. Since CCUs are not prepaid credits, there is no shrinking balance to watch as a spending signal.